Shoppers in a hardware store ask a handheld assistant which aisle and which fitting they need. It streams replies from Claude Opus 4.6 with adaptive thinking, and the front end throws away all reasoning text while waiting for the first words of the answer.

Discarding that text on the client still means receiving it. Claude Opus 4.6 defaults to `"summarized"` for `display`, the option in the Messages API `thinking` field that sets what thinking blocks hold. Setting it to `"omitted"` makes the stream send no thinking text, so the answer starts sooner:

```json
{
  "thinking": {"type": "adaptive", "display": "omitted"}
}
```

No beta header is needed. The bill stays the same, because `display` doesn't change what Claude generates. To lower cost, the developer lowers `output_config.effort`, which scales down the whole response, thinking included.